**Q: New to this. How do I actually get Claude Code to make an artifact, and what do I do with it afterward?**

Ask your session for an artifact, or simply ask for something visual. An artifact is a live, shareable web page of the session's work. One of Anthropic's sample prompts is: "Make an artifact walking through this PR — the diff, the reasoning, and what I tested." Claude Code builds the page and gives you a link, which you can open in your browser or in the desktop app. To share the page, use its header. Later updates publish to the same URL automatically, so the link you handed out stays the one to use.